A biologist on a discovery team reads a chemistry colleague's note saying that a compound dissolves poorly and may not be permeable enough. She wonders which molecular properties lie behind those two problems. Inductive Bio's Claude marketplace listing points to a pair of physicochemical properties: LogD, which measures lipophilicity, and pKa, which describes acid/base ionization. The listing calls them "key drivers of solubility and permeability," which are exactly the two concerns in her colleague's note. Both properties can be predicted through the Inductive Bio MCP server, which gives Claude users access to Inductive Bio's LogD and pKa models. She could add the Inductive Bio plugin to Claude and have those predictions surfaced directly in conversation while discussing the compound.